**Decision guide: storage and pod placement for Binder Gauntlet on Kubernetes**

Under Route B of Binder Gauntlet (a plugin in anthropics/life-sciences for designing de novo miniprotein binders), a Claude Code session runs each GPU step as a Kubernetes Job. All of those Jobs mount one work volume, a single PersistentVolumeClaim, at `/work`. The questions below settle how it is set up.

*Does the cluster offer a ReadWriteMany storage class?* If so, use it, and pods may land on any GPU node. If not, use ReadWriteOnce and pin every pod to one GPU node with a `kubernetes.io/hostname` selector. The cluster README considers the pinned arrangement fine for a first run.

*How large should the volume be?* Tens of gigabytes is enough, provided that the weights are in the container image. Route B calls for exactly that: the compute administrator bakes the design tools, their weights, `bash` and `tar` into an image at build time, so that no job downloads anything. The image must be pullable from the namespace.

*How do files get on and off the volume?* Through a small utility pod that mounts it and sleeps. Small inputs and outputs move with `kubectl cp` against that pod, and brief CPU commands run in it with `kubectl exec`. Both the volume and the pod are modelled in `workspace.example.yaml`.

*Which labels and taints should the Jobs target?* The GPU pool's node labels and taints become the Job's `nodeSelector` and `tolerations`, and they differ between clouds and between sites. If your role may read nodes, this command shows them:

```bash
kubectl --context <ctx> get nodes --show-labels
```

Otherwise, ask the platform team. The GPU resource name, which the device plugin advertises, is `nvidia.com/gpu` unless that team says otherwise.